**Q: Where do I declare the data shape and starting values for a custom widget in the email-agent demo (anthropics/claude-agent-sdk-demos)?**

That declaration is called a UI state template. It is a TypeScript file in `agent/custom_scripts/ui-states/`, for example `my-state.ts`. Import the `UIStateTemplate` type from `'../types'`, describe your data with an interface, and export a `config` holding `id`, `name`, `description` and `initialState`:

```typescript
// agent/custom_scripts/ui-states/my-state.ts
import type { UIStateTemplate } from '../types';

interface MyState {
  items: Array<{ id: string; name: string }>;
  count: number;
}

export const config: UIStateTemplate<MyState> = {
  id: 'my_state',
  name: 'My State',
  description: 'Description of what this state represents',
  initialState: {
    items: [],
    count: 0
  }
};
```

The starting values go in `initialState`, here an empty list and a count of zero.